**`@claude` as the trigger in Claude Code cloud-provider workflows**

`@claude` is the trigger phrase in Anthropic's Claude Code GitHub Actions example workflows for Amazon Bedrock, Google Cloud's Agent Platform and Microsoft Foundry. They listen to three events, and a job-level `if` looks for the phrase in a comment body or in an issue's body or title. On public repositories, any user's comment containing the phrase starts the workflow.

```yaml
on:
  issue_comment:
    types: [created]
  pull_request_review_comment:
    types: [created]
  issues:
    types: [opened]

jobs:
  claude-pr:
    if: |
      (github.event_name == 'issue_comment' && contains(github.event.comment.body, '@claude')) ||
      (github.event_name == 'pull_request_review_comment' && contains(github.event.comment.body, '@claude')) ||
      (github.event_name == 'issues' && (contains(github.event.issue.body, '@claude') || contains(github.event.issue.title, '@claude')))
```